`tunnel_id` is the only path parameter of the Claude API's List Tunnel Certificates endpoint, `GET /v1/tunnels/{tunnel_id}/certificates`. It is a string that holds the ID of the tunnel, in the form `tnl_...`, and it determines whose certificates are returned. The endpoint is part of the Tunnels API, a research preview that requires the `anthropic-beta: mcp-tunnels-2026-06-22` header and may change without a deprecation period.